Which model pays the most tokens for the system prompt that the Claude API adds automatically to enable tool use? In the pricing table, the top figure is 804 tokens, reached with a `tool_choice` of `any` or `tool`. The same model also leads under `auto` or `none`, at 675 tokens, which is 129 fewer. Both values belong to Claude Opus 4.7, and they apply to requests that provide at least one tool. The next-largest entries, on Claude Opus 4.6 and Claude Sonnet 4.6, are 497 and 589 tokens.